**One Ruby script, three machines, three kinds of credential**

Picture the same Claude Managed Agents script on three laptops. The first has `ANTHROPIC_API_KEY` set, the second has `ANTHROPIC_AUTH_TOKEN` set, and the owner of the third signed in with `ant auth login`. The code needs no edits between them, because all three are sources that the Ruby client accepts when it is constructed without arguments. On the third laptop the sign-in will not be renewed by the `anthropic` gem (true through at least 2.22.0). The line that covers every case is:

```ruby
client = Anthropic::Client.new
```